Kofi inherited a dashboard whose parser looks for tool calls named `TodoWrite`. Running it with the Claude Agent SDK on Claude Haiku 4.5, he sees calls named `TaskCreate` and `TaskUpdate` instead, and the dashboard shows nothing.

Claude Code offers its task-tracking tools, which let Claude keep a todo list, in two alternative forms. Wherever the tools are available, it provides the four Task tools: `TaskCreate`, `TaskGet`, `TaskUpdate` and `TaskList`. When `CLAUDE_CODE_ENABLE_TASKS=0` is set, it provides `TodoWrite` in their place. Kofi can set that variable to get `TodoWrite`, or rewrite the parser for the Task tools.

The choice applies only where the tools are available. In Claude Code v2.1.268 and later, that means Claude Opus 4.7, Claude Sonnet 4.6, Claude Haiku 4.5 and earlier models by default, while any other model needs an opt-in such as `CLAUDE_CODE_ENABLE_TODO_TOOLS=1`.